"Grab everything and I'll sort it out later" is how a wealth advisor has always gathered company numbers. She carries the habit into Claude, then spends her afternoon trimming output before a client meeting about dividend safety.

Claude's financial integrations, such as Daloopa and Kensho, can pull extensive datasets that span hundreds of metrics over many years. Asking for all of it wastes time, makes processing more complex, and makes it harder to concentrate on what matters for the analysis at hand.

The order of work should be reversed. She first settles the analytical objective, which here is judging whether a company's cash generation looks healthy. Then she asks Claude only for data that directly supports that objective, for example free cash flow over a defined set of quarters. Targeted requests like this give more manageable outputs and cleaner, more actionable results.